**Q: Can I assume "Allow API keys to perform sensitive actions" is off if none of our admins remember touching it?**

No, go and look. Anthropic turned the setting on in some Claude Console organizations to keep existing scripts working, so it can be active without any of your admins having enabled it. Its state is shown on the Security page: https://platform.claude.com/settings/security.

The setting lets API keys perform the Admin API's sensitive actions, such as changing a member's role or enabling an API key, which otherwise require an access token. Anyone who finds a leaked key gets that ability as well. If you find it on, work out whether a script or tool still depends on it, and switch it off once nothing does.